"We're on Foundry, so any model will do," says the product lead of an airline crew-rostering assistant. Roster negotiations run long, and the team wants older turns condensed without building a summarizer.

Threshold compaction does this job: the Messages API summarizes older context once input tokens reach a trigger. It is in beta and takes a `compact_20260112` edit in `context_management.edits` and the beta header `compact-2026-01-12`.

The lead's assumption skips a question, because Microsoft Foundry comes in two hosting variants. Microsoft Foundry (hosted on Anthropic) supports threshold compaction on 17 models. Microsoft Foundry (hosted on Azure) supports it on 7: Claude Opus 5.5, Claude Opus 5, Claude Opus 4.8, Claude Sonnet 5.6, Claude Sonnet 5.5, Claude Sonnet 5 and Claude Haiku 5.5. The team has to confirm its hosting variant first and pick a model second.